**Our dashboards rely on Prometheus scraping the self-hosted Claude Managed Agents server. Will adding `cma-egress` on Kubernetes break that?**

It will unless you prepare. The server chart upgrade that enables the egress gateway also adds a network policy over the servers' pods, and that policy closes port 9464, the metrics port. Before the upgrade, tell the chart where Prometheus runs by setting `server.telemetry.prometheus.scraper.namespace` in `cma-server-values.yaml`. Here Prometheus runs in a namespace called `monitoring`:

```yaml
server:
  telemetry:
    prometheus:
      scraper:
        namespace: monitoring
```

One case differs. If you set `egressGateway.ownAPIPortPolicy: true` to keep your own limit on API port 8400, leave `scraper.namespace` unset and allow the Prometheus scraper on port 9464 in your own network policies instead.